# Review comments on `halt_everything()`

The helper below, written with the Python SDK for Claude Managed Agents (beta), is meant to shut down all workflow runs in a session. A workflow run is the server-side execution of a program that the agent wrote to coordinate other agents.

```python
def halt_everything(client, session_id):
    client.beta.sessions.events.send(
        session_id,
        events=[{"type": "user.interrupt"}],
    )
    print("All runs stopped")
```

**The printed message is false.** `user.interrupt`, sent with no `session_thread_id` or with the primary thread's ID, halts only the agent's turn. Open runs might carry on or might pause, and their events might not reveal which. A paused one might sit waiting for a message that tells the agent to continue, and its lifetime keeps elapsing until it possibly ends with `timeout_error`.

**Ask the agent instead.**

```python
client.beta.sessions.events.send(
    session_id,
    events=[
        {
            "type": "user.message",
            "content": [{"type": "text", "text": "Stop all of your workflow runs."}],
        },
    ],
)
```

Report success only after each run emits `workflow_run.status_ended`, which still arrives for runs that end after an interrupt. A run that was stopped has `result` `{"type": "stopped"}`.

**Handle `anthropic.BadRequestError` on that send.** Two idle states refuse a `user.message` with 400. With `requires_action`, answer the waiting tool calls and retry; sessions with async tools can take the message while calls are open. With `budget_reached`, the message is refused until the budget is raised or removed.

**Document the side effect of the budget path.** Lifting the budget resumes the runs that it paused, except those that an interrupt paused as well. That holds even when the only goal is to get the stop message accepted, so callers should expect runs to resume before the agent stops them.